# How to tell your own proxy which developer sent a Claude apps gateway request

The Claude apps gateway is configured by one YAML file, conventionally `gateway.yaml`, and its `upstreams` list says where inference goes. An upstream with `provider: anthropic` normally talks to the Anthropic API, but its `base_url` can name a proxy that you run. To let that proxy attribute spend per developer, turn on `forward_user_identity`. The gateway must run Claude Code v2.1.233 or later.

**Step 1: Add the proxy as an upstream.** The option defaults to `false`, so set it explicitly:

```yaml
upstreams:
  - provider: anthropic
    base_url: https://upstream-gateway.internal.example.com
    auth:
      api_key: ${PROXY_KEY}
    forward_user_identity: true        # default false
```

**Step 2: Confirm who owns the `base_url`.** Developer emails go to whichever server that URL names, so enable the option only for a proxy you operate. Leaving `base_url` at its default, the Anthropic API, while `forward_user_identity` is on makes the gateway refuse to start.

**Step 3: Read the identity headers in the proxy.** Each request forwarded to this upstream gains up to three headers, filled from the token that your identity provider (IdP) issued:

| Header | What it carries |
| - | - |
| `x-claude-gateway-user-id` | The IdP subject, taken from the token's `sub` claim |
| `x-claude-gateway-user-email` | The developer's email, when the IdP supplied one |
| `x-litellm-end-user-id` | The developer's email, when the IdP supplied one |

**Step 4: Start the gateway.** It reads the file once, at startup, so run `claude gateway --config /path/to/gateway.yaml` after the edit.